**Q: I have the GitLab token in hand. Where does it go in Claude Tag?**

It goes in as a connector, which requires the Owner role or the Claude Tag Admin permission in your Claude organization.

1. Open **Organization settings > Claude Tag** at https://claude.ai/admin-settings/claude-tag.
2. Under **Claude's access**, select the **Claude's connectors** tab and click **Add**.
3. Search for **GitLab** and select it.
4. Paste the token into **Claude's personal access token**.
5. Click **Connect**.

Be aware that the first GitLab token added from this tab is on in every workspace and channel as soon as you save it.